**Q: Polling an MCP server for finished jobs is costly. Webhooks coming?**

They're planned. The Model Context Protocol (MCP) roadmap updated 2026-11-16 lists server-initiated events as a prioritized deliverable, owned by the Tasks & Events Working Group. The work covers channels and subscriptions for push delivery, including webhooks. As MCP takes on asynchronous workloads through Tasks and other events, the maintainers want extensions that let a server tell a client when work has finished, without relying purely on expensive client-side polling. This item belongs to the Agentic Messaging Primitives priority area. Roadmap items reflect current thinking, so it may be deferred or delivered differently than described.